Having read her property-management API's docs, Lucía is tempted to start firing requests at her new tool server to see what comes back. She also wonders whether one read-through is enough before writing test questions.

The MCP Server Evaluation Guide in Anthropic's mcp-builder skill (anthropics/skills repository) addresses both points. In step 2, Tool Inspection, she lists the MCP server's tools, inspecting the server directly, and learns their input/output schemas, docstrings and descriptions without calling the tools at this stage. Step 3, Developing Understanding, repeats step 1 (reading the API documentation) and step 2 multiple times until her understanding is good. During those passes she thinks about which tasks to create and refines her understanding, aiming for tasks that are reasonable and realistic but very challenging. Using the tools comes afterward, in step 4.